"Quality bar" is the name that `/claude-api cost-optimize` gives to whatever a project uses to judge its LLM calls: an eval, a test suite, or outcome checks. Its job is to separate genuine savings from regressions when Claude API spend drops. Step 0 of the workflow looks for it in the project. If nothing of the kind exists, the report says so prominently and the user is asked what outcome check they can provide, while the audit itself continues.